**A reply to a manager who asked why Cowork session totals moved in late November**

Hi Priya,

The step in our session chart matches a definition change in the Claude Enterprise Analytics API on November 20, 2026. It affected chats in Chat and Cowork unified, which the List User Activity endpoint reports in two objects, `chat` and `sessions`, inside `chat_cowork_unified_metrics`.

Before that date, a chat became a session once it moved into a Cowork cloud session, a sandbox where Claude runs code. It kept counting as a session on later days, and uploading certain file types was enough to cause the move. The new rule tied sessions to work done on a given UTC day. The first successful Bash command, file creation or file edit by Claude opened the session, and the end of that UTC day closed it.

Anthropic said that `sessions.distinct_session_count` could rise as a result, and that it could fall for some users. Our chat total was also expected to move: `chat.distinct_conversation_count` could rise, because a chat was counted there on every day that it received a message, including a message that counted in `sessions`.

You asked me to restate October under the new definition, and the API can't give us that. Activity from before the change reached a chat was not recounted. I also can't label individual chats as old-rule or new-rule, because the API did not expose which rule a chat follows. The rollout was gradual, existing chats could switch later than new ones, and each chat stayed on the previous rule until it switched. The days after November 20 can therefore mix both definitions, so I will annotate that stretch of the chart.

Daniel